`InputRequiredResult`, the Model Context Protocol (MCP) 2026-07-28 result meaning that a request cannot yet be completed, does not need an `inputRequests` map. A server may return only `requestState`, since the schema requires at least one of those two fields. The schema labels this state-only form as load shedding:

```json
{
  "resultType": "input_required",
  "requestState": "eyJwcm9ncmVzcyI6IjUwJSIsInN0YXRlIjoicHJvY2Vzc2luZyJ9"
}
```